**Marking good, warning and critical states on a page**

To flag an item as matched, needing review or blocking, Claude for Manufacturing artifacts use one of three CSS classes: `status--good`, `status--warn` or `status--critical`. Each sets its text in the strong semantic token over the matching soft token, such as `--warn` on `--warn-soft`, and the accent color is never used. The label is uppercase `--text-xs` at weight 600, letter-spaced by `0.04em`, inside a small rectangle with a 2px radius. The plugin's artifact style guide calls this component the status pill.

```html
<span class="status status--good">Matched</span>
<span class="status status--warn">Review</span>
<span class="status status--critical">Blocking</span>
```